**Decision guide: fix the name, drop the beta, or ask for help**

Three responses are open to a developer whose Claude API request is refused because of a beta, meaning an experimental feature requested through the `anthropic-beta` header or the SDK's `betas` parameter. The refusal is a `400` with error type `invalid_request_error`, and its message reads like this:

```
Unexpected value(s) `invalid-beta-name` for the `anthropic-beta` header. Please consult our documentation at platform.claude.com/docs or try again without the header.
```

The text between the first pair of backticks is the value that was turned down. Compare it with the name given in the feature's documentation, then choose.

**The two strings differ.** Correct the request. An invalid name produces this error, and the remedy is the exact documented name, such as `context-management-2025-06-27` for context editing. Copy that name instead of adjusting the words or the date until it looks plausible.

**The two strings match.** Consider access. A beta that your organization can't use draws the identical `400`, so further edits to the spelling will not help. Check the Claude Platform release notes too, since updates to beta features appear there and betas may be deprecated or removed.

**The request works acceptably without the feature.** Follow the message's second suggestion and try again with no `anthropic-beta` header. The beta feature is then not enabled for that request. Some endpoints, such as `/v1/agents` for Claude Managed Agents, need their own beta header on every request, so this option does not suit them.

**Production traffic is affected.** Contact support at https://support.claude.com/, which handles production issues.